**The `authToken` property when PHP finds two environment credentials**

The `authToken` property of `Anthropic\Client` is empty when the client is built without a credential while both `ANTHROPIC_API_KEY` and `ANTHROPIC_AUTH_TOKEN` are set. In the Anthropic PHP SDK release for Claude API version `2026-10-21`, the key is the one sent. The first client built that way also calls `error_log()` with this text:

```text
Anthropic: ANTHROPIC_API_KEY and ANTHROPIC_AUTH_TOKEN are both set. Using ANTHROPIC_API_KEY.
```

It is written once for each process, which on a web server means once for each request. Unset the variable you don't use to stop it.